Someone who wants Claude to look at a picture has three routes, all of which use the feature called vision. Without writing code, they can drag the picture into the claude.ai chat window or upload it there as they would any file. While trying out prompts in the Claude Console, they can attach it to a **User** message block in the Playground. A program sends the picture by making an API request.